Two developers at a game studio have different complaints about Claude Code. Lars, on a Windows workstation, finds file searches slow in a huge local asset folder. Amara, on Linux, presses Ctrl+V to paste a screenshot and the image can't be read from her clipboard.

Claude Code 2.1.332 helped each of them. On Windows machines with 6 or more CPUs, it improved the speed of Glob in large local folders by walking folders in parallel. A search that is stopped at its time limit now lists what it found. Lars has eight CPUs, so his machine qualifies.

On Linux, the Ctrl+V message now names the package to install when images can't be read from the clipboard, either `wl-clipboard` or `xclip`. Amara installs the package that her message names.